**Why are the time savings for Claude's elapsed-time clock given as percentages? I need minutes.**

*I'm estimating latency for our agent and would rather have absolute numbers.*

Minutes wouldn't transfer to your system. An agent's wall-clock time includes its tool runs. In the Claude Opus 5.5 tests of the "time matters" sentence and elapsed-time clock, the search and fetch tools were hosted by Anthropic's evaluation harness, and your tools will run at another speed. Anthropic therefore reports time as a ratio between configurations.

One caveat applies to the DRACO research benchmark. The runs sent tool use through an internal safety check that customer requests don't have, adding time to each request. Without the changes, the single agent made about twice as many requests and the team about a third more, so the savings probably look slightly larger.